**`fallback` block position and thinking validation**

The `fallback` block in server-side fallback (beta) marks a handover from a model that refused to the next model. Its position matters on later requests, because the Claude API relies on it to validate the thinking around it. If a request includes thinking from both sides of the handover and the block has been removed or relocated, the API rejects that request. On the next turn, the block belongs exactly where it appeared.